# How to apply for the Claude Team plan for scientists

Anthropic offers research groups a discounted version of its Claude Team subscription, called the Claude Team plan for scientists. These steps cover getting a group onto it.

**1. Check who may apply.** Applicants must be principal investigators (PIs) or equivalent. The institution must be an accredited university or a nonprofit research institute, and the work must fall within the natural sciences, mathematics, computer science, engineering, or a related field. Anthropic sends for-profit companies, contract research organizations and industry R&D teams to its Team and Enterprise plans instead.

**2. Check whether your field still has room.** Anthropic's program page carried a note that promotional pricing had reached capacity for labs in Computer Science, AI/ML, Data Science and Informatics, and Software, Computer and Electrical Engineering. It encouraged those labs to check back soon as updates to the program continue.

**3. Submit the application.** You confirm your institutional affiliation and give a brief description of your research.

**4. Wait for review.** Most applications are reviewed within 5-7 business days, and approval arrives by email.

**5. Add seats.** An approved applicant can add seats right away. Standard seats cost nothing, and Premium seats cost $15 per month.

**6. Confirm the price.** Those rates are promotional pricing for verified research groups. They run for 12 months from sign-up, go to a limited number of groups, and are not guaranteed. Anthropic confirms final pricing after verification at sign up.